**Encryption key catch-up for organization webhooks**

Encryption key events in organization webhooks (Claude API, beta) report that your key management service keeps refusing a customer-managed encryption key, or that the key works again. Since events can be missed without notice, catch up by listing your keys and validating each one. For a key about which no event reached you, a validation result of `success` ends the check, unless Messages API requests fail.